**Hit a 429 with the Anthropic Java SDK. Should I parse `retry-after` and sleep before it tries again?**

For the SDK's own automatic retries, you don't need to. The Anthropic Java SDK reads the `retry-after` response header and pauses for the time it specifies before the next attempt. If the response has no such header, the SDK falls back to a short exponential backoff, meaning the wait grows from one attempt to the next. A 429 Too Many Requests is among the statuses it retries, by default up to two times, so this waiting happens inside the call you already made.